A new matter cannot take a name that an open or archived matter already has without the user being asked to choose another. The check covers both `matters/<slug>/` and `matters/_archived/<slug>/`, and it comes before the intake interview. The name being checked is the slug, a lowercase, hyphenated identifier such as `zenith-renewal`. This check opens the `new <slug>` subcommand of the matter-workspace skill in the ai-governance-legal plugin, part of Anthropic's claude-for-legal repository.